**Old function results piling up**

Bongani works on a logistics assistant in which Claude calls functions to look up shipments. The conversations he submits in bulk carry piles of old lookup results, and he has written his own code to strip them out.

The Message Batches API (beta endpoint `POST /v1/messages/batches`) accepts an optional `context_management` parameter in each request's `params`. It takes a `BetaContextManagementConfig` value or null, and it controls how Claude manages context across multiple requests, such as whether to clear function results or not. Bongani can configure clearing there instead of maintaining his own trimming code. One restriction applies: `context_management` cannot be combined with `compaction`, the parameter that summarizes a conversation into a single `compaction` block. A given request should set one or the other, never both.